`PRICING_TIERS` is the array of per-minute rates behind the Video SDK cost calculator in the partner-built Zoom plugin's minutes-calculation guide (anthropics/knowledge-work-plugins). Each entry pairs an upper limit, `upTo`, with a `pricePerMinute`. The rates are labeled as examples only, and the guide's comment tells readers to check current Zoom pricing. Its final tier sets `upTo: Infinity`, so it covers all minutes left after the earlier tiers.

```javascript
// Pricing tiers (example - check current Zoom pricing)
const PRICING_TIERS = [
  { upTo: 10000, pricePerMinute: 0.0050 },
  { upTo: 50000, pricePerMinute: 0.0040 },
  { upTo: 100000, pricePerMinute: 0.0030 },
  { upTo: Infinity, pricePerMinute: 0.0025 }
];
```